**Checklist: four places to inspect in a strict tool's `input_schema`**

Applications that handle protected health information (PHI) need a schema check before enabling strict tool use on the Claude API. Marking a tool with `strict: true` makes Claude's inputs follow the tool's JSON Schema, and to do that the API compiles the `input_schema` into a grammar, through the pipeline that also serves structured outputs. The schema outlives the request: it can remain in a temporary cache for as long as 24 hours after its latest use. That cache is separate from message content and lacks the PHI protections given to prompts and responses.

Inspect each strict tool for PHI in these locations:

1. Property names.
2. `enum` values.
3. `const` values.
4. `pattern` regular expressions.

The Python tool definition below shows where the first two live.

```python
{
    "name": "search_hotels",
    "strict": True,
    "input_schema": {
        "type": "object",
        "properties": {
            "city": {"type": "string"},
            "check_in": {"type": "string", "format": "date"},
            "guests": {"type": "integer", "enum": [1, 2, 3, 4]},
        },
        "required": ["city", "check_in"],
        "additionalProperties": False,
    },
}
```

Its property names are `city`, `check_in` and `guests`, and its `enum` values are the integers 1 through 4. All of them belong to the schema that gets compiled and cached, and all are generic. This tool has no `const` or `pattern`, but a schema that uses either keyword needs the same inspection. When code assembles schemas from live data, check the generated `input_schema` as well as the template, because the generated version is what the API receives.